**Tracing "is not supported for this model" to its cause**

Suppose a Messages API request to Claude Sonnet 5.5 comes back with error code 400 and this message:

```
"thinking.type.enabled" is not supported for this model. Use "thinking.type.adaptive" and "output_config.effort" to control thinking behavior.
```

The dotted names are paths into the request. The first points at the `type` field inside the `thinking` parameter, which configures extended thinking (Claude's step-by-step reasoning before an answer). The wording means that the request carried the legacy configuration `thinking={"type": "enabled", ...}`, for example with `"budget_tokens": 1024`.